`CLAUDE_CODE_IDLE_COMPACT_MIN_TOKENS` is a Claude Code setting, listed in the 2.1.299 changelog, that changes the 200K-token minimum for idle compaction. Idle compaction is the terminal feature that compacts a large conversation left idle for about 54 minutes, before its prompt cache expires. A separate switch in settings.json turns the feature off entirely:

```json
"idleCompaction": false
```

Both controls need Claude Code v2.1.290 or later.